**I planned to forward every log line from my async tool call to Claude the moment it appears. Updates are basically free, right?**

They aren't. On the Claude API, a progress update for an async tool call is a `tool_result` block with `"status": "running"`, and each one costs a request plus a response from Claude. A build that prints 200 lines, forwarded one at a time, would need 200 requests and 200 responses.

Buffer the output instead. Collect whatever arrives between one request and the next, then send all of it as a single `tool_result` block for that call. The block should state that the work is still running, name the job ID, and carry only the output that hasn't been sent yet.